A project management app sells to an architecture firm with forty employees. The developer wants Anthropic to be able to distinguish requests from individual employees and considers registering each person as a separate customer.

On the Claude API, a user profile stands for the end customer, so the firm gets a single profile. To identify the person behind a request, the app can also set the optional `metadata.user_id` on the Messages request. In the Python SDK, `profile_id` is the firm's `uprof_` ID:

```python
message = client.messages.create(
    model="claude-opus-5-6",
    max_tokens=1024,
    messages=[{"role": "user", "content": "Hello, Claude"}],
    user_profile_id=profile_id,
    metadata={"user_id": "employee-17"},
)
```

This `user_id` sits in the request's own `metadata` object. A user profile also has a field named `metadata`, but that is separate and isn't where the person's identifier goes. All forty employees' requests carry the firm's profile ID.